A retired teacher has inherited her brother's house and is weighing whether to sell it. She knows the street address but little about the house's likely value, the neighborhood, or whether prices nearby are rising or falling. The Zillow plugin in the Claude marketplace covers each of those questions. Its listing says it provides detailed property information by address, city and neighborhood real estate insights, Zestimate home value estimates, and information on local market trends. A Zestimate is Zillow's estimate of a home's value. With the plugin added to Claude, she can look up the house by its address, check its Zestimate, and read about real estate in the surrounding city and neighborhood.